Working in a brand-new Google Cloud project, a DevOps engineer at a small fintech startup has been switching services on one at a time as she reaches each step of setting up Claude apps gateway, the sign-in and request-forwarding service for Claude Code. She would rather do it once.

The Google Cloud example deployment of Claude apps gateway begins by enabling all ten service APIs it uses with a single `gcloud services enable` command:

```bash
gcloud services enable \
  aiplatform.googleapis.com \
  artifactregistry.googleapis.com \
  sqladmin.googleapis.com \
  secretmanager.googleapis.com \
  iamcredentials.googleapis.com \
  iam.googleapis.com \
  compute.googleapis.com \
  servicenetworking.googleapis.com \
  run.googleapis.com \
  container.googleapis.com
```

She first selects the project with `gcloud config set project "$PROJECT_ID"`, using a `gcloud` CLI authenticated through `gcloud auth login`. Creating the service account, pushing the image and provisioning Cloud SQL come after this step.